Each time a retailer signs up for a customer-support chatbot and brings its own storage, an engineer at the chatbot company sets up a workspace by hand. He wants a script to do it. Claude Platform's Admin API can create a workspace with Enterprise Frontier Safeguards (EFS) that is linked to one customer and uses that customer's Amazon S3 or Google Cloud Storage bucket.

The create-workspace call needs a credential that can attach storage. It sets these fields:

| Field | Value |
| --- | --- |
| `user_profile_id` | The retailer's user profile ID |
| `safeguards_storage` | The retailer's registered bucket |
| `transcripts_storage` | The same registered bucket |
| `external_key_id` | The retailer's key, if one was registered |

Before the script runs, Anthropic must have approved the retailer's user profile, and the bucket must already be registered.